# Checklist: updating your `ant` CLI setup after a workspace move

Use this checklist when your project moves to a different Claude Console workspace and you want to keep an existing profile in the `ant` CLI, the command-line tool for the Claude API. A profile is a named sign-in with its own settings. The steps use `other-ws` and apply to interactive sign-in on your own machine.

1. **Take stock.** `ant profile list` shows your profiles, and `ant profile get` reads the one you plan to reuse.

   ```bash
   ant profile list
   ant profile get --profile other-ws
   ```

2. **Decide what changes.** `ant profile set` can write `workspace_id`, `base_url`, `organization_id`, `scope`, `client_id` and `console_url`. A move within one organization calls for `workspace_id`.

3. **Record the new workspace.**

   ```bash
   ant profile set workspace_id wrkspc_01... --profile other-ws
   ```

4. **Mint a matching token.** Step 3 does not rebind credentials issued earlier, so sign in again under the same profile. On a host without a local browser, add `--no-browser`.

   ```bash
   ant auth login --profile other-ws
   ```

5. **Confirm.** Run `ant auth status` and read the `(active)` rows for the credential source and workspace. An `ANTHROPIC_API_KEY` or `ANTHROPIC_AUTH_TOKEN` in your environment takes precedence over the active profile.

6. **Restore your usual profile.** The sign-in in step 4 made `other-ws` active. To go back, run `ant profile activate default`.